A new hire on a retailer's contracts team has three flagged clauses and needs to know which ones go to someone senior. The escalation-flagger skill in Anthropic's claude-for-legal commercial-legal plugin sorts terms into three groups, measured against the fallback range documented in the team's playbook.

A term clearly inside that range needs no escalation. One clearly outside it, or one that appears on the automatic-escalation list, is escalated. The third group is the uncertain term: ambiguous, novel, or arguably inside the range but only by an argument that is a stretch. Claude is told to escalate those anyway and to note the uncertainty explicitly, because an unneeded escalation takes about 30 seconds of an approver's time while a missed one means signing an unapproved term.